**Q: Doesn't a 401 always mean a bad or absent token? Ours is present on the Linked billing unlink request, and I believe it's good.**

Those are two of three causes. In Linked billing, part of the Claude Platform OAuth beta, the unlink endpoint (`POST /v1/user_profiles/{id}/unlink`) and the status check (`GET /v1/user_profiles/{id}`) both answer `401` when:

1. The request carries no credential.
2. The credential is invalid.
3. The federation rule behind the credential doesn't grant the `workspace:developer` scope.

The third case is the one that your assumption skips. These calls use your operator service account's access token from Workload Identity Federation, and that token has to come from a rule with `workspace:developer`. The scope is the default, so look at whether the rule was set up differently.